A geological survey's core-sample analyzer is written in Go. Its developer has called `Agents.New`, `Environments.New` and `Sessions.New` so far, and he follows the pattern when attaching material to a session by typing `client.Beta.Sessions.Resources.New`. The build fails on that line.

Session resources in Claude Managed Agents (beta) break the naming pattern. They have no create method, and the SDK method is `add`:

```
Go:                  client.Beta.Sessions.Resources.Add
Python, TypeScript:  client.beta.sessions.resources.add
```

A colleague scripting the same step in Python would hit the equivalent problem with `resources.create`, which doesn't exist either. The other methods keep the usual names. Go has `Get`, `Update`, `List` and `Delete`, and Python and TypeScript have `retrieve`, `update`, `list` and `delete`. Session resources are `delete`-only for removal, with no `archive` method.